A product-manual chatbot on the Claude API reuses the same long manual through the prompt cache. To chart total input, the developer took the input token number from each OpenTelemetry span and added the cached read and write numbers. The chart now runs higher than it should.

The formula counts cached tokens twice. On Claude's spans, each of which records one step of a trace, `gen_ai.usage.input_tokens` already includes the tokens read from the prompt cache and the tokens written to it. The cache attributes must not be added on top.

The fix is to remove the cache terms and sum `gen_ai.usage.input_tokens` alone. He also limits the sum to spans that count each token once: `anthropic.model_request`, `anthropic.compaction`, and `anthropic.session.outcome_evaluation` among API spans, plus `anthropic.messages.create` spans of kind `CLIENT` for requests without API spans.